**`@Claude !restart` after connecting an AWS role**

`@Claude !restart` is a message you send in a Slack thread to make Claude continue from a fresh session that has your organization's current Claude Tag configuration.

```text
@Claude !restart
```

It helps when an AWS role was connected while the thread was already running. Try asking Claude to use AWS first, and restart only if it still can't. Threads started after the role was connected need neither step, because they pick up the connection automatically.